"Ask the soil analyst, then write the planting advice from its answer." That line sits in the prompt of a farm-planning assistant, written as if handing off work were a function call that returns a value on the spot.

Delegation in a Claude Managed Agents (beta) multiagent session has different timing. When the coordinator, the agent that delegates, spawns a subagent, the spawn returns immediately and carries no result. The subagent works in its own thread, and its report arrives in a later coordinator turn.

The coordinator's `system` prompt should describe that sequence: hand off the soil analysis, continue with work that does not depend on it, and write the advice once the report has come in. Threads run in parallel, so a rainfall helper can be started alongside the analyst. The client needs no orchestration code for this; it creates one session and reads one stream.